No ready-made score arrives from the Compliance API's Security posture endpoint, and no count by group either, so a "passed out of total" figure has to be calculated. Following the summary line of the Security posture page, the passed number is the entries rated `passed`. The total takes entries rated `passed`, `failed` or `not_attested` and drops any whose `status` is `attestation_not_enabled`. Both numbers ignore `descriptive` entries. All of the inputs are the `rating` and `status` fields in `controls`.